**Q: I'm building a cost estimator. If compaction summarizes a prompt over 100,000 tokens on Claude Haiku 5.5, do I charge the reply at long context prices as well?**

Only if the reply's own prompt is over 100,000 tokens. In Anthropic's October 21, 2026 test on Claude Haiku 5.5, using the Messages API with compaction at a token threshold, a compaction's summary and its reply are each priced by the size of their own prompt. Model them as two line items and compare each prompt with the 100,000-token line separately. The summary's prompt in that test was the triggering prompt plus 44 tokens. With the default trigger of 150,000 tokens, all 3 summaries per 45-request session had prompts over 100,000 tokens; with a trigger of 90,000, no prompt did.